An architecture firm's software group uses Claude Models on Google Cloud (Anthropic managed) for two tools. One answers building-material questions through the Messages API, and the other is a Managed Agents agent that writes project reports. Both feel sluggish on long output, and the group would prefer a single model for the pair.

Fast mode addresses the slowness with up to 2.5x higher output tokens per second at premium pricing. On this platform the Messages API offers it for Claude Fable 5.2, Claude Mythos 5.2, Claude Opus 5.6 and Claude Opus 5.5. Managed Agents offers it for Claude Opus 5.6 and Claude Opus 5.5.

Either Opus model therefore covers both tools, whereas Claude Fable 5.2 or Claude Mythos 5.2 would speed up only the question tool. The group sets `speed: "fast"` on each Messages API request and on the agent's model object.